**How Claude identifies itself for a custom connector**

A custom connector is a remote MCP server that a customer adds to Claude by URL. When the server uses OAuth, Claude has three ways to identify itself to the server's authorization server. It can present the Client ID Metadata Document (CIMD) that Anthropic hosts for it. It can register through Dynamic Client Registration (DCR, defined in RFC 7591). Or it can use an OAuth client ID that the customer registered with the server's developer and typed into the dialog for adding the connector.